The identifier `claude-api@anthropic-agent-skills` names the Claude Code plugin for the `claude-api` skill, an Agent Skill with Claude API reference material. A manual install adds the marketplace and then installs the plugin:

```text
/plugin marketplace add anthropics/skills
/plugin install claude-api@anthropic-agent-skills
```

Claude Code can also perform the installation for you when given the instruction "Install the claude-api plugin from the anthropics/skills plugin marketplace".